For a workshop handout, a programming instructor called Kwame wants to reuse three things from the Model Context Protocol (MCP) project: several pages of explanatory documentation, an excerpt of the specification, and some project code. He assumed that one license line at the bottom would cover them all.

Two licenses are involved. MCP documentation is made available under the Creative Commons Attribution 4.0 International license, found at https://creativecommons.org/licenses/by/4.0. That rule excludes specifications. The specifications go together with the code, and both are released under the Apache License, Version 2.0, unless the Core Maintainers have approved another open license as an exception.

Kwame sorts his handout accordingly. He treats the documentation pages as Creative Commons Attribution 4.0 International material, and he treats the specification excerpt and the code as Apache 2.0 material.